**So `grounding.py` in commerce-agents applies whichever model I use, correct?**

No. In Anthropic's GitHub repository anthropics/commerce-agents, `grounding.py` is for earlier models only. The module belongs to `commerce_common`, the package of mechanisms that both the shopping agent and the merchant agent build on, and it holds `GroundingRule`, the matchers and `first_forced_tool`. It isn't the only part of `commerce_common` tied to earlier models: history compaction and `round_closes_turn` in `turn.py` carry the same condition, and `prompt_assembly.py` uses a second system block for per-request context on earlier models.